The same file edit can cost different amounts on two Claude models, because each model has its own token prices. Claude Sonnet 4.6 charges $3 per million base input tokens and $15 per million output tokens, while Claude Opus 4.6 charges $5 and $25. Those standard rates are the ones to look up when estimating a request that uses the text editor tool, which shares its pricing structure with the other tools used with Claude and follows the input and output prices of the model in use.